**Q: We use GitHub Enterprise at work. I ran `/ship` in Claude Code and got no pull request, just a message. What now?**

It depends on the wording. `/ship` is the Claude Code command that opens a pull request and then keeps working on it, and two messages can stop it from opening one here.

If the message contains `doesn't show a sign-in there`, sign the GitHub CLI in to your Enterprise host from your shell, replacing `HOST` with that host:

```
gh auth login --hostname HOST
```

If the message contains `can't tell that the remote`, the fix is manual: push the branch yourself and open the pull request yourself.